A wildlife field guide app asks Claude Opus 5.6 for one enormous species chapter. The response stops, and `content` is an empty list. The developer is tempted to add an empty `assistant` message or a placeholder before asking for the remainder.

Neither is needed under Resumable Messages (beta, header `resumption-2026-10-08`), which continues a paused turn through a resumption token. An empty `content` here means that no block of the turn was complete at the pause. In that case the resuming request keeps `messages` exactly as it was and adds only the token in `resumption`. With the Python SDK, where `paused` is the paused response, a short guard before the turn's first resume covers both situations:

```python
if paused.content:
    messages.append({"role": "assistant", "content": paused.content})
```

The request then goes out with `resumption={"type": "enabled", "token": ...}` set to the paused response's token, and the API replays the unfinished block.